**Scheduled tasks after Remove**

Scheduled tasks stay when a user clicks **Remove** next to an earlier import under **Import history** in Claude Desktop on third-party (3P). A scheduled task in the Claude tab that belonged to one of the removed projects no longer has a project, however, even after the new export file is imported. Other imported data stays as well, such as memory that doesn't belong to a project.